Locating mail and then reading it is covered by three tools when Gmail is connected to Claude. For searching there is `search_threads`. For reading, one tool is named for threads, `get_thread`, and another for messages, `get_message`. All three belong to the Gmail connector for Claude and appear among the tools on its page in the Claude marketplace on claude.com.